Complaints reach an on-call engineer at a logistics company: the firm's integration with Claude sometimes fails and sometimes feels slow. It offers several separate tools, and he cannot tell which one is causing the trouble.

If the connector is published in the Claude directory, the health part of Claude's connector dashboard is where he should look. In the public beta announced on June 8, 2026, it shows a health score, error rates, and latency, meaning response time. It also gives per-tool error breakdowns, so errors appear separately for each tool the connector offers. He can read the health score for an overall view, check latency against the reports of slowness, and use the breakdown to find the tool whose errors stand out. Access is through the Submissions page, with Admin or Owner access on a Team or Enterprise plan.